Before his team installs a chat-bot plugin, a lead engineer wants to know which commands its setup step is declared to use on a laptop.

For the Telegram plugin in Anthropic's claude-plugins-official repository, the answer is in the header of the `/telegram:configure` skill, which saves the bot token and reviews access policy:

```yaml
allowed-tools:
  - Read
  - Write
  - Bash(ls *)
  - Bash(mkdir *)
  - Bash(echo *)
  - Bash(chmod *)
```

The skill declares Read and Write, plus Bash limited to four patterns: `ls *`, `mkdir *`, `echo *` and `chmod *`. Several of these match steps in the skill's instructions. It uses `echo` to print the state directory path, `mkdir -p` to create that directory, and `chmod 600` on the `.env` file that holds the token.